**Q: Claude has just asked to run my search tool, and the result will be huge. Can I squeeze in a summary before I return it?**

Not at that point. On-demand compaction, the Claude API beta enabled by the `compact-2026-09-04` header, rejects a request in which the last `assistant` turn ends in a tool call whose results haven't been sent. The tool results for that turn have to come first.

So the order is fixed: run the tool, send its results, and only then send the request with `compaction: {"type": "summarize"}`. Because the conversation in that request must still fit the model's context window, an agent that expects large tool results should compact earlier, after a completed turn, while there is still room for them.